Tool calling is open to a fallback model just as it is to the requested model under server-side fallback, the Claude API beta that retries refusals on another model. One streaming limit applies. A refusal that arrives while a tool-use block is still open, whether for a client tool, a server tool or an MCP tool, is returned with no retry, and the block's input can be cut off. That refusal can still have a token for your own retry. A non-streaming request without a schema is retried at this same point.